A couple of hours and a lander on the moon, versus twelve-plus hours and no result for Claude Opus: that was the outcome when Cursor's Nate Schmidt re-ran his programmable space-flight simulator test with an unchanged prompt. The successful model deliberately skipped the moon on its first attempt, flying only to low orbit to gather telemetry for the next trip, and landed a few attempts afterward. As Anthropic reported in July 2026, that model was Claude Fable 5.